An agency that builds museum audio-guide apps keeps a config file with three branches, one for each place its clients buy Claude access. Each branch has its own list of models allowed to run code in a hosted container, along with its own maturity flag. The developer suspects that the lists differ and dreads keeping them in sync.

The containers are cloud sandboxes, which the Managed Agents API provides, and that API has one support listing shared by all three platforms:

| Platform | Status | Models |
| --- | --- | --- |
| Claude API | Beta | All models |
| Claude Platform on AWS | Beta | All models |
| Claude Models on Google Cloud (Anthropic managed) | Beta | All models |

For Claude Managed Agents, the three branches can collapse into a single entry. The required beta header is `managed-agents-2026-04-01`.